Take a list of organization webhook endpoints ordered A, B, C, D, E, with a cursor at E and a page size (`limit`) of 2. Asking the Claude API's beta `GET /v1/organizations/webhooks` call for what precedes E yields A and B, the first two endpoints ahead of the cursor, and not the adjacent pair C and D. This is how the `before_id` query parameter behaves when given an endpoint's ID. In such a response, `has_more` considers only endpoints that sit before the cursor. The request needs `anthropic-beta: webhooks-2026-10-07`.